**Q: How was the work split between Accenture and Cox Communications? Did the consultants arrive with their own program and hand it down?**

Accenture chose not to impose a top-down program. The Claude case study of June 29, 2026 says its approach was to expand the foundation Cox already had, seeding champions across the company's different technology stacks and training teams so that they could train others. After that, Accenture built the products: the marketing and sales agents, along with the harnesses with context and data systems. Cox's role was to steer the work toward its highest-value priorities. Accenture was already embedded across Cox as a strategic transformation partner when the B2B marketing and sales rebuild began.